`client.beta.organization.claude_tag.bundles.domains.delete` removes a domain entry, a rule that allows or blocks Claude's requests to hosts, from a Claude Tag Bundle. The Python call takes the entry ID and a `bundle_id`. Its response has `"type": "bundle_domain_deleted"` and returns the entry's ID in `bundle_domain_id`. The Claude Tag API is in beta and available to Claude Enterprise organizations only.

```python
client = anthropic.Anthropic()

deleted = client.beta.organization.claude_tag.bundles.domains.delete(
    "apr_01Tk7mWb4XcQ9dF2yLs8Vn3e",
    bundle_id="capp_011CZkZjLP1cWxj5EtMmdgbq",
)

print(deleted.bundle_domain_id)
```